The Euromonitor Passport connector for Claude is designed for five groups of professionals: those working in insights, strategy, research, marketing, and consulting. It brings Euromonitor International's global market intelligence into Claude and lets these users put their market questions in natural language, with answers grounded in Passport's own data and expert analysis.